Forced status messages are something to replace when you migrate Messages API code to Claude Opus 5.6. Their replacement is progress updates. The migration checklist gives this step for three starting models, namely Claude Opus 4.6, Claude Opus 4.5 and Claude Opus 4.1. It doesn't appear for Claude Opus 4.7 and later Opus models, or for the Sonnet starting models.